**How much can a Compliance Access Key with the user-data scopes actually see or destroy?**

A great deal. A Compliance Access Key is a credential for Anthropic's Compliance API, and its scopes define what it is permitted to do. With `read:compliance_user_data`, the key can read every chat, file, project and session transcript in every organization that it covers. That includes content the primary owner has never seen, so the key's view is not limited to what that owner has looked at. With `delete:compliance_user_data`, the key can delete chats, files, projects and code artifacts, and the deletion is permanent. A key that covers several organizations has the read reach described here in each of them.